The Zoom Revenue Accelerator API, as inventoried in the Zoom plugin's `revenue-accelerator.md` reference, has 75 endpoint operations, 51 path templates and 6 tags. The tags group the operations by subject. Accounts has 2 operations, Conversations has 34, CRM has 12, Deals has 8, ScheduleMeetings has 1 and Teams has 18. The Zoom plugin is a partner-built Claude plugin in the anthropics/knowledge-work-plugins GitHub repository.